`report.html`, the viewer for an eval built with `/claude-api build-eval`, is gitignored under the recommended commit, so each teammate regenerates it. The lite builder comes with the claude-api skill and is absent from the repo. Running any `/claude-api` command extracts it at `shared/evals/report/build-report-lite.mjs` along with the guides. After that, `node` runs the builder on the flow directory:

```bash
R="<base directory>/shared/evals/report"
B="$R/build-report.mjs"; [ -f "$B" ] || B="$R/build-report-lite.mjs"
node "$B" .claude/hillclimb/<flow>/
```

`<base directory>` is the base directory shown when the skill loaded.